An importer of machine parts follows Taiwanese affairs and wonders whether a news agency's data feed would contain only that agency's own reporting. She also cares about official announcements and about whether a circulating claim has been checked.

The CNA TAIWAN NEWS connector (中央社新聞) for Claude covers more than CNA's own content. According to its Claude marketplace listing, the data also includes "government bulletins, fact-checking reports, and other publicly available third-party information." Bulletins and fact-checking reports are named as examples of a wider category, which is third-party information that is publicly available.

This material comes in addition to the news releases, world yearbook entries and news photos that the listing counts. To use the connector, the importer needs an active account with a registered subscription plan.